At a small software firm, the support lead chats with Claude in Claude.ai, the developers work in Claude Code, and an internal tool calls the API. The person maintaining their release-notes instructions dreads keeping three versions.

One version is enough if the instructions are a skill, a folder with a SKILL.md file. Anthropic's "Complete Guide to Building Skills for Claude" lists portability as a core design principle: skills work identically across Claude.ai, Claude Code and the API. A skill created once works across all surfaces without modification. The guide attaches one condition, which is that the environment supports any dependencies the skill requires. If the release-notes skill includes executable code in its scripts/ directory, for example, the maintainer should check that each environment where it runs supports whatever that code depends on.